The cold-start-interview skill, part of the commercial-legal plugin in Anthropic's anthropics/claude-for-legal repository, does not rely only on what the team says in the interview. It tells Claude to read the seed documents, which include the team's recent signed agreements, and extract the actual playbook positions from them. Claude is also instructed to note deltas, meaning differences, between the positions the team states and what was signed.